Natural language interactions in Model Context Protocol (MCP) prompt templates most often rely on plain text messages. A server following the 2026-07-28 specification sends such a message as an object with two fields, one that labels the type and one that holds the words. A request to review some Python code, for example, looks like this:

```json
{
  "type": "text",
  "text": "Please review this Python code:\ndef hello():\n    print('world')"
}
```

MCP calls this form text content, and `"type": "text"` identifies it.